HIPAA eligibility on Claude Platform extends to token counting, the feature that reports how many input tokens a message contains before it is sent to Claude. The applicable endpoint is `/v1/messages/count_tokens`, and its status for HIPAA readiness is "Eligible". Zero data retention is a separate status for the same endpoint, also eligible, though restrictions apply there to Covered Models.